**Q: I opened our organization environment from the Code tab and can't edit anything. I also can't find the "Web" admin setting. Did I lose permissions?**

Both match changes to Claude Code on the web in Claude Code 2.1.277 (September 18, 2026). On Team and Enterprise plans, organization environments began opening as a read-only summary from the Code tab. Editing is done under Admin settings → Cloud environments.

The admin Claude Code setting that was labeled "Web" was renamed "Cloud sessions", so look for that label instead. The release also removed the redundant read-only Mobile row that sat beneath it.